Renee Sithole runs the front office of a small veterinary clinic and has been using Claude to draft appointment reminders. She has worked out a few tricks of her own and wonders whether there is a place where people trade that sort of thing and get help when they are stuck. Anthropic presents the Claude Community for this purpose, describing it as a place "where problem solvers think together." People get involved in it to share solutions, help each other, and, in Anthropic's words, "push the boundaries of what's possible with AI." Renee can take part in person through Claude Community Events or online in the Claude Discord, where builders learn from each other and share their work.